**Does Skip all approvals override my MCP tool policy in Claude Desktop on 3P?**

I assume that once users pick this mode, my `toolPolicy` blocks are worthless.

**Answer:** That assumption is wrong. **Skip all approvals** (Claude Desktop 20.3155.0 or later, enabled with `skipApprovalsEnabled`) lets Claude act in a task without most prompts, but it respects the `toolPolicy` entries that set per-tool permissions on a managed MCP server. A tool that you set to `"blocked"` stays blocked. Claude also still asks the user before using any of these:

* a tool that you set to `"ask"`
* a tool that the user set to **Always ask**
* a built-in connector's write tool that has no policy entry

No safety classifier reviews Claude's actions in this mode, so set `"ask"` or `"blocked"` on the tools that you want to keep controlled.